Three `stop_reason` values on a Claude API on-demand compaction request (beta `compact-2026-09-04`) mean that no summary came back but a changed request may work. `"max_tokens"` says the summary was cut off, so resend with a larger `max_tokens`. `"model_context_window_exceeded"` says there was no room for the summarization prompt, so resend with shorter `instructions` or fewer messages. `"tool_use"` says the model called a tool instead of writing the summary, so resend with `instructions` that tell it not to call tools.